`/v1/messages` with `inference_geo` is the one applicable endpoint named for the data handling statuses of Claude Platform data residency. The `inference_geo` parameter selects where model inference runs for a request, either `"us"` or `"global"`. A Messages API call to that endpoint carrying the parameter on a supported model is eligible for HIPAA readiness. It is also eligible for zero data retention, subject to the restrictions that apply to Covered Models.